**`~/.claude/output-styles/` in Claude Code**

Each Markdown file in `~/.claude/output-styles/` defines one output style, which is a set of instructions that adjusts how Claude works. Output styles can adapt Claude Code for uses beyond coding, and they can add teaching or review modes. In the terminal, Claude Code reads these files at startup. After adding a new style or editing an existing one, restart Claude Code.